**Lovable MCP Server: knowledge tools**

The Lovable MCP Server, a Claude marketplace connector for creating, iterating on, inspecting and deploying Lovable projects, has knowledge tools at two levels, the workspace and the project. Each level has a get tool and a set tool:

- `get_workspace_knowledge`
- `set_workspace_knowledge`
- `get_project_knowledge`
- `set_project_knowledge`

That makes four knowledge tools among the 24 tools named in the connector's marketplace listing.